Design-space-explore, the CAD variant generation skill in Anthropic's Claude for Manufacturing plugin, writes a manifest with one row per variant and never removes a row because the variant failed or was skipped. The skill states that "A dropped row is indistinguishable from a variant nobody considered." If such rows disappeared, the trade study built on the manifest would report a design space, the range of possible designs, narrower than the one that was actually explored.